**Action button is set to "Open Claude." Press or hold?**

Hold it. Once the Action button has been assigned the "Open Claude" control, the gesture is Hold to Open: holding the Action button gives you access to Claude for iOS.

To revisit the assignment, it's made in the Settings app. Go into the "Action Button" settings, swipe until you see "Controls," click "Choose a Control...", scroll to "Open Claude," and click back into Settings. Using the Action button with Claude for iOS is available on iOS 18 and above.